On Thursday a nursing student looks for Monday's study chat in the Claude sidebar and finds only a short list of the latest conversations.

The short list is Recents, part of the new look for Claude on the web and Claude Desktop, which is in beta and rolling out gradually on Free, Pro, Max, and Ultra plans. Recents shows chats from the last day, or the most recent chats.

She can widen it by hovering over Recents and clicking the filter icon, which offers the last week or "All chats." The last week covers Monday. Alternatively, clicking "Show all" shows the rest of her chats in Library, where chats and artifacts are organized by day.